A collection of 700k words fits within 1M tokens on Claude models that predate Claude Opus 4.7, since they pack about 750k words into that amount. On later models the same text would likely exceed 1M tokens, because that budget now corresponds to roughly 555k words, or around 2.5M Unicode characters. The cause is the current tokenizer, which debuted with Claude Opus 4.7.